**"Bring what you can" requires a seat in the Claude Enterprise organization**

"Bring what you can" is the option in a Claude Enterprise domain claim that moves existing data from a personal Claude account into the organization's Enterprise workspace. It has a prerequisite: the organization's admin must add the user, with a seat, before the user can bring the data. A user without a seat should ask the admin for one. The option isn't available at all if the organization has turned on HIPAA readiness or customer-managed encryption keys (CMEK), where starting fresh is the only choice.